**Q: People keep telling me to make my Claude prompts "clear and direct." What does that actually mean in practice?**

It means giving Claude three things: context, the output format you want, and constraints. Each one answers a question that a new colleague would ask you before starting the same task. Context covers what the reply is for, where it goes, and who reads it. Output format covers what the reply looks like, including its length and whether Markdown is allowed. Constraints cover what the reply must stick to or leave out. For an app built on Claude Platform, a one-line task such as "Write a reminder for this appointment" followed by a few lines of data supplies none of the three. One workable layout is three paragraphs, one for each part.